A software engineer at a Medicare Advantage plan has been asked by her medical director where an AI review tool gets its rules for approving or holding a request. The tool is the Prior Authorization Review Skill, a Claude Code skill in Anthropic's anthropics/healthcare GitHub repository that drafts prior authorization recommendations for a payer's reviewers.

She can point to one file: `plugins/healthcare/skills/prior-auth/references/rubric.md`, titled the Prior Authorization Decision Rubric. It defines the decision rules that generate APPROVE, PENDING or DENY recommendations. Its opening instruction to Claude is: "Before making any decision, always read this file first to understand the current policy." Because the decision logic is configurable in that file, reading it first is how Claude learns which policy is in force. The recommendations remain drafts that require human review before they become final.